After the Windsurf editor rebranded, Claude Code updated its labels to match in version 2.1.162. A user looking for Windsurf in the `/ide` menu, in `/terminal-setup` or in `/scroll-speed` on that release will find a different entry for the same editor. In all three of those places the editor is called Devin Desktop.